Where should the token for a Zoom video session be created, and where must the SDK secret stay out of view? The JWT belongs on the server, where it should always be generated, and the SDK secret should never be exposed on the client side. Both instructions are among the must-remember rules for the Zoom Video SDK UI Toolkit in the Zoom plugin's `ui-toolkit/web` skill, found in anthropics/knowledge-work-plugins.